# Design note: classifying errors from the Claude Messages API

**Decision.** The client for the beta `POST /v1/messages` endpoint keys its error handling on `error.details.error_code`, the specific code in the response body, and treats HTTP status as secondary. General HTTP errors, which any method can return, still need a default path.

**Reason one: streams lose the status.** A code is paired with its status only when the API rejects the request before streaming begins. Afterward the status is already 200, and an error comes through the stream without one. The identifier is then the code if present and `error.type` otherwise. In Python:

```python
def identify(error):
    details = error.get("details") or {}
    return details.get("error_code") or error["type"]
```

**Reason two: status 400 covers unrelated problems.** Among its codes are these families:

- Compaction: `compaction_block_ambiguous`, `compaction_block_misplaced`, `compaction_content_mismatch`, `compaction_incomplete_turn`, `compaction_nothing_to_summarize`, `compaction_signature_invalid`, `compaction_too_many_tool_references`, `compaction_tool_changes_mismatch`.
- Threads: `thread_already_continued`, `thread_continue_in_flight`, `thread_fingerprint_mismatch`, `thread_unsupported_request`.
- Tools: `available_tools_limit_exceeded`, `tool_name_conflict`, `tool_reference_unresolved`.

**Reason three: other statuses also hold specific codes.** A partial table follows.

| Status | Codes |
|---|---|
| 402 | `linked_organization_billing_unavailable`, `linked_organization_spend_limit_reached` |
| 403 | `linked_billing_required`, `organization_media_urls_disabled`, `permission_not_held`, `user_profile_billing_not_authorized`, `user_profile_not_billable` |
| 404 | `thread_not_found` |
| 409 | `skill_read_blocked_undecryptable` |
| 413 | `request_body_too_large_after_decoding` |
| 429 | `contract_spend_limit_reached` |

Spend limits show why the code matters: the linked-organization limit is a 402, while the contract limit is a 429.